# Practice problems: which token, if any?

Each problem involves a Claude API request with Resumable Messages (beta). A resuming request continues a turn by sending a resumption token.

**1.** A resuming request returns a 5xx error.
*Send it again with the same token. A 429, a stream `error` event and a response that never arrives get the same treatment. The API bills each retry that it serves, and server tools can run again. A 400 with a `resumption_` code needs that code's fix, and a `thread_` code needs the thread error steps.*

**2.** A bug clipped the end of a stored token, and the API returns the 400 code `resumption_token_invalid`.
*The code means malformed or not issued by Anthropic. Send the token unchanged, as it was received.*

**3.** The API returns the 400 code `resumption_token_unusable`.
*Find the cause. For a request outside the token's scope, resend from inside the scope. For an expired token, or one that the API can't use, continue without a token.*

**4.** The third response of an unfinished turn has no token, but the token from the first response hasn't expired.
*Repeat the resuming request that used that token, with its blocks, and discard the later responses. Expect that server tools may rerun. After that token expires, this route is closed.*

**5.** A response has no usable token and stopped with `tool_use`.
*Retry, start again and ask Claude to continue are meant for unfinished turns without a usable token. Stops of `tool_use` and `end_turn` have their own stop-reason steps.*